**`on_hold` is saved before the refresh token is sent**

`on_hold` is a flag on each customer's stored token record in Anthropic's Python refresh sample for Claude Platform Linked billing (Claude Platform OAuth beta). The sample's `refresh_connection()` function writes it as True, with `hold_reason="lost"`, before the refresh token goes out, so the hold remains if the process stops partway. A later call that loads a held record raises `RefreshOnHoldError` and sends nothing, even with `force=True`. Below, `load_tokens` and `save_tokens` reach the developer's secret store, `hold_error` builds the exception, and `replace` comes from `dataclasses`.

```python
tokens = load_tokens(connection_id)
if tokens.on_hold:
    raise hold_error(connection_id, f"Reason: {tokens.hold_reason}.")
# ... expiry check, build the request ...
held = replace(tokens, on_hold=True, hold_reason="lost")
save_tokens(connection_id, held)
```